**SEP-2596: the four questions it left open**

SEP-2596, titled Specification Feature Lifecycle and Deprecation Policy, is a Final, Process-type proposal for the Model Context Protocol (MCP), created on 2026-04-17. It defined Active, Deprecated and Removed states for individual features, but it left four matters unresolved. These were how long Tier 1 SDKs must support a specification revision, where telemetry for the "negligible adoption" criterion would come from, whether features should have maturity tiers, and whether deprecation should be signaled on the wire. The SEP is preserved as a historical record, so the current MCP specification and its changelog hold the authoritative requirements.